**What's the wire format for an MCP cancel message?**

In the Model Context Protocol (MCP) specification, version 2026-07-28, a cancellation message is a JSON-RPC notification whose method is `notifications/cancelled`. Its params carry `requestId`, the ID of the request to cancel, and may also carry `reason`, an optional string that can be logged or displayed:

```json
{
  "jsonrpc": "2.0",
  "method": "notifications/cancelled",
  "params": {
    "requestId": "123",
    "reason": "User requested cancellation"
  }
}
```

This example asks for request `123` to be terminated. A client on the stdio transport uses this message to cancel. On Streamable HTTP, the message is neither required nor expected, because closing the SSE response stream is the cancellation signal there.